**Bad and good treatment of candidates who are not invited**

The file `gotchas.md` in the hiring-screener skill, part of Anthropic's small-business plugin in the anthropics/knowledge-work-plugins repository, pairs bad and good handling for failures that make a shortlist unfair or indefensible or that damage an owner's reputation with candidates. Three of the pairs concern applicants who do not get an immediate interview.

| Situation | Bad handling | Good handling |
|---|---|---|
| A fact is missing from the resume | "Candidate 23: no EPA cert listed. Declined." | Mark "cannot assess" and draft a short question |
| A decline needs wording | "We've decided to go with candidates who have more experience," sent to someone more experienced than the person hired | A true, useful reason, or no reason given kindly |
| Most applicants are waiting | Send three invites and leave the other 37 for later | Draft all 40 replies in one pass |

On missing facts, the skill reasons that silently dropping someone is how a small business loses the hire it wanted over a formatting problem. Being bad at resumes is not being bad at the job.

An invented reason is a lie the candidate can sometimes check, and such lies circulate in a mid-size town and invite arguments the owner never needed. The skill's honest model is: "The 608 Universal is what ruled it out for this role. If you get it, send me a note."

Silence is judged costlier than any decline. A candidate left two weeks without a reply tells people, and word can reach the person the owner wants to hire next year. Declines are therefore meant to go out once the decision is real, not when the role closes.